**Doing capacity planning. If every new signup gets its own Claude workspace for custom Skills, where do we hit a ceiling, and is it final?**

The ceiling is 1,000 workspaces per organization, and that number is a default. Since a multitenant platform on the Skills API isolates custom Agent Skills by giving each tenant a workspace, your tenant count grows against that limit one for one. At 50 signups a month, for instance, 1,000 workspaces would be used up in 20 months. If tenant isolation calls for more than the default allows, contact your Anthropic account team.